**Q: Prerequisites for the research step of Anthropic's Clinical Trial Protocol skill?**

There are two. The research step (Step 1, "Research Similar Clinical Protocols and Evidence") of the Clinical Trial Protocol skill in the anthropics/healthcare GitHub repository lists one required file and one required tool. The file is `waypoints/intervention_metadata.json`, which holds the details of the device, drug or biologic under study and is the first thing the step reads. The tool is the ClinicalTrials.gov MCP Server. Both are named as requirements for a step whose job is researching similar clinical trials, FDA guidance documents and published protocols.